A developer deploys a separate copy of a support chatbot for each retailer and wants each copy's Claude calls charged to its retailer. She has each retailer's token but doesn't know where it goes in a request.

With Linked billing, part of the Claude Platform OAuth beta, the customer's OAuth access token takes the place of her operator service account's credential. In the Anthropic Python SDK she passes it as `auth_token` when building the client:

```python
client = anthropic.Anthropic(auth_token=customer_access_token)

message = client.messages.create(
    model="claude-opus-5-6",
    max_tokens=1024,
    messages=[{"role": "user", "content": "Hello, Claude"}],
)
```

For a quick test with the `ant` CLI, she sets `ANTHROPIC_AUTH_TOKEN` to the token for that command. In a raw HTTP request, the token travels as a bearer token in the `Authorization` header, and the request carries no `x-api-key` header.